`/effort ultracode` turns ultracode on for the current Claude Code session, and `/effort ultracode on` does the same. `/effort ultracode off` turns it off. The explicit `on` and `off` arguments require Claude Code v2.1.284 or later. The command acts on the session, while the `ultracode` settings key is the form that persists.

```
/effort ultracode on
/effort ultracode off
```